**Writing my own conversation loop against the Claude API with Claude Fable 5.2. Give me a review checklist so returned thinking doesn't get invalidated.**

Check that the loop is append-only. Claude Fable 5.2 has preserved thinking, so returned thinking blocks get a prefix check against the `system`, `tools`, and messages that preceded them. Three habits keep those blocks valid:

1. Return each assistant turn exactly as the API gave it to you. That includes thinking blocks whose text is empty.
2. Build `system` and `tools` once for each conversation, then send that same copy on every request.
3. Add every update as a new message at the end, and leave it where you put it.

These habits are enough only if nothing rewrites your requests on the way. With the MCP connector, also pin each server's tool list.